**Q: My project is just a folder on my laptop. Do I have to upload it somewhere before the Code tab in Claude Desktop can work on it?**

No. Pick the **Local** environment when you start the session. In the Code tab of Claude Desktop, the environment determines where Claude executes, and Local means Claude runs on your own machine with direct access to your files. Choose it in the environment selector, then click the project folder control next to the selector and point it at the folder on your laptop. The other environments put Claude somewhere else: Cloud uses Anthropic-managed infrastructure by default, SSH uses a remote machine, and WSL on Windows uses a WSL 2 distribution.